Omar maintains an open-source library and wants Claude Code to update an outdated example while he triages issues. He would like to hand off the job in one sentence and not sit through the conversation.

In Claude Code's agent view (research preview), that handoff is called dispatching. Omar runs `claude agents`, types a prompt describing the task into the input at the bottom, and presses `Enter`. A new background session, a full conversation running without a terminal attached, starts on the task. It appears as a row showing whether it's working, waiting on him or done.

Two details shape the new session. It uses the model shown in the agent view header, so Omar checks the header before dispatching. The permission mode it starts in depends on how he opened agent view.